**My coworker can ask Claude to look something up online right in the project chat. On my machine only the threads do that. We both use Claude Desktop on third-party (3P). What's different?**

Compare your app versions first. A project chat is the chat in which Claude starts a thread, meaning a task of the project, for each piece of work. In Claude Desktop 20.10192.0 or later, Claude can use Web Search and Web Fetch in the project chat itself. In an earlier version, Claude uses those two tools only in the project's threads, which matches what you describe.

After an update to 20.10192.0 or later, web access in the project chat follows the same settings as in a task, so those settings decide what Claude can use there.